**Briefing: the Pyvar Arch Storage plugin**

Pyvar Arch Storage is a plugin listed in the Claude marketplace. Its subject is the storage architecture of pyvar, a codebase hosted on GitHub at github.com/fibtecltd/pyvar. The listing sums up its scope in one line: "Arch: Redis cache, PostgreSQL/SQLAlchemy, S3/MinIO Parquet object store".

That line names three storage layers. The first is a cache built on Redis, an in-memory data store. The second is PostgreSQL, a relational database, paired with SQLAlchemy, a Python library for working with SQL databases. The third is an object store on S3 or MinIO that holds Parquet, a columnar file format.

One item ships in the plugin, a skill named `pyvar-arch-storage`. The skill consists of architecture notes written for people who contribute to the pyvar codebase, and the notes explain how pyvar stores its results.

The skill's description gives more detail about two of the layers. It calls the Redis component a "fail-open Redis result cache". In general usage, fail-open describes a component whose failure lets the work continue instead of blocking it. The description also lists SQLAlchemy async models, meaning database models used with asynchronous code, and the `VaRJob` audit table. On the marketplace page the description is cut off with an ellipsis after the `VaRJob` audit table, so these three items are the visible part of a longer list.